**Q: My understanding is that with the Taskrabbit MCP connector, Claude just quotes a price straight away once it confirms that a service exists in my area. Is that how it works?**

No, there is a step in between. The Taskrabbit Booking Assistance listing on the Claude marketplace says that when a service is available, Claude first guides the user through scoping questions. These questions are there to establish what the user needs, and they cover things such as room count, space type and other relevant details. After that, Claude surfaces local pricing, which the listing calls "accurate local pricing," and connects the user with a booking link. The order described is availability, scoping questions, and then the price and the booking link.